**Q: I'm new to estimating. What goes into a job's cost when the quote-build skill in Claude for Manufacturing prices it?**

Step 4 of quote-build, the skill in Anthropic's Claude for Manufacturing plugin that quotes make-to-order jobs, builds the cost from material with its scrap allowance, labor, machine and burden, setup, outside processing and tooling. Every line cites where its number came from: standard cost, an actual purchase price with its purchase order (PO) and date, or the actual cost from a specific prior work order.

Labor, machine and setup use hours derived per operation in Step 3 from a ladder of four rungs: a current routing, closed-job actuals, the confirmed design, then first principles. Those hours are applied rung by rung, never as a single hours rule for the whole job.